**Every group in our Claude Enterprise org has a `source_type` field. What do the values mean, and does it matter?**

It matters, because the field tells you what the Admin API will let you do with the group. There are two values:

* `"direct"`: your enterprise made the group itself, either through the Admin API or in claude.ai organization settings (`https://claude.ai/admin-settings`). These groups work with all of the group endpoints, reads and writes alike.
* `"scim"`: your identity provider provisioned the group. The API can read it but cannot modify it.

A group that an admin built by hand in the settings page and a group that a script created through the API therefore behave identically, since both are `direct`. Only the provisioned `scim` groups are read-only.